Acme's platform administrator, Ingrid, has been copying one release-audit script into a dozen repositories by hand so that each team can run the same multi-agent check in Claude Code.

The script is a dynamic workflow, JavaScript that orchestrates many subagents (available on paid plans, with API access and on supported cloud platforms; Pro users enable it in `/config`). To share one across teams or repositories, she can include it in a Claude Code plugin. The script goes in a `workflows/` directory at the plugin root, or the `workflows` manifest field points to a different location.

The command name changes, because plugin workflows are namespaced by the plugin's name. With a plugin called `acme-tools` and a script whose `meta.name` is `release-audit`, teams type:

```text
/acme-tools:release-audit
```